A food truck's ordering bot hands the kitchen a preparation note through a tool, and a test suite compares each note to an expected string character by character. The suite passed on Claude Haiku 3.5. After the switch to Claude Haiku 5.5, some tests fail, and the only difference is a line break at the very end.

The cause is a known change: Claude 4.5 and later models, including Claude Haiku 5.5, keep trailing newlines in tool call string parameters. Messages API code written for Claude Haiku 3.5 or Claude Haiku 3 that matches those strings exactly has to allow for them. One way in Python, where `note` is the parameter value from the tool call:

```python
assert note.rstrip("\n") == expected_note
```

The same adjustment belongs anywhere else the bot compares tool parameters exactly, such as menu item lookups.